A data team starts long processes from Claude Code cloud sessions on its own servers. Once the conversation goes quiet, the session's slot is released for inactivity, although the administrator, Jonas, would like it to stay put while those processes run.

Jonas manages a self-hosted environment (public beta, Team and Enterprise plans), where the runner process executes the sessions. `--hold-idle-file <path>` names a file that his host keeps changing to hold an idle session on the runner, delaying the release set by `--release-idle-session-min`.

```bash
claude self-hosted-runner \
  --environment-secret-file /etc/runner/secret \
  --release-idle-session-min 30 \
  --hold-idle-file /var/run/runner/hold
```

The flag is unset by default, pairs with `SELF_HOSTED_RUNNER_HOLD_IDLE_FILE`, and requires Claude Code v2.1.311 or later. The hold has a limit: `--max-hold-min`, `1440` minutes by default, releases the session anyway.